Two people at different companies want help with prior authorization packets in Claude.ai. Lena is an Organization Owner setting things up for her whole department, and Arjun is a reviewer using Claude on his own. Each assumes the first move is to hunt through settings for an install button.

For the Prior Auth Review sample skill, both of them begin the same way. Step one is to download the ZIP file for prior-auth-review-skill. Step two is to review the sample skill thoroughly, including its README.md file, and make edits and adjustments: Lena fits it to her organization's workflows, and Arjun fits it to his own. The upload comes after that. Lena, on a Team or Enterprise plan, uploads the zip file through her organization's skills and plugins, while Arjun opens skills in Claude, selects Add and chooses the upload option.